Cleared turn-scoped messages and `role: "system"` messages placed mid-conversation share one rule under preserved thinking on the Claude API. Each keeps replayed `thinking` blocks valid provided it stays at its original place in the history and is resent verbatim on later requests. With both conditions met, the prefix check, which verifies that the conversation before a thinking block is unchanged, finds nothing to object to.